A tenant administrator lets engineers link Claude Code to whatever outside tools they like, with one exception: a retired build server that nobody should be calling anymore. He worries that shutting it out by its label will miss people who labeled it differently.

Claude for Government provides the **Blocked connectors** list, empty by default. It sits under the **Any connector** choice of **Member-added connectors**, on the **Connectors** card in the **Integrations** category of the admin portal's **Config** page. Entries block connectors, which are links from Claude to other systems, in Claude Code. His worry is justified: an entry by **Server name** matches the name a connector is given, not the server it reaches. An entry by server URL suits his goal better, and such entries also apply to plugins' servers in Claude Desktop 2.16120.0 or later. **Member-added connectors** needs the agency's **Claude Code** section to take effect.